Back-to-back requests from a flashcard generator keep returning `previous_message_not_found`, and the developer suspects the two calls did not run in the same workspace. Reading deployment configs has not settled it.

The suspicion is reasonable. Cache diagnostics, the Messages API feature that compares a request with the one named in `previous_message_id`, requires both to share an organization and workspace. The way to confirm the workspace depends on the platform:

- **Claude API:** read the `anthropic-workspace-id` response header on each of the two responses and compare the values.
- **Claude Models on Google Cloud (Anthropic managed):** compare the workspace ID contained in the two request URLs.

Differing values explain the result. If they match, look at the other typical causes: the earlier request omitted the `diagnostics` object, or too much time passed between the two.